Members of a Discord channel can call a Claude Code bot with a typed phrase such as "hey claude" and skip the @mention, provided the bot is given regexes that count as a mention. Letter case makes no difference, because the patterns are matched case-insensitively. In the Discord plugin from anthropics/claude-plugins-official, these regexes are held as an array in `access.json` under the key `mentionPatterns`, for example:

```jsonc
"mentionPatterns": ["^hey claude\\b"]
```